**Two jobs were misconfigured overnight: one used a mistyped key, the other a key missing a scope. Which one ate our Compliance API quota?**

The second one. A request that fails authentication is rejected before it reaches the rate limiter and consumes nothing. That covers a missing key, an unrecognized key such as your mistyped one, and a Claude API key sent where a Compliance Access Key or Admin API key is required. A valid key that lacks the endpoint's required scope gets further: each request spends one quota unit of the shared limit before the 403 comes back, so a job looping on 403s drains the budget that your other keys use. The exception is the Security posture endpoint, which checks the scope before the rate limit, so its missing-scope 403 costs no quota.